**How do I switch on fine-grained tool streaming in the Claude API? New endpoint, new event types?**

You need neither. Fine-grained tool streaming, which delivers tool input as Claude writes it without server-side buffering, takes two steps. First, set `eager_input_streaming` to `true` on every user-defined tool that needs it. Second, enable streaming on the request. In Python, a tool definition looks like this:

```python
{
    "name": "make_file",
    "description": "Write text to a file",
    "eager_input_streaming": True,
    "input_schema": {
        "type": "object",
        "properties": {"filename": {"type": "string"}},
        "required": ["filename"],
    },
}
```

The setting is per tool, so mark each one you want streamed this way. Fragments reach you through the same Streaming messages events that standard tool use relies on.